A gardening advice chat opens with small questions about when to water seedlings. Twenty turns later, the same user asks for a full crop-rotation plan across six beds. The developer's workaround is to end the chat and start a new one with a higher setting whenever a hard question arrives.

Claude Sonnet 5.6 has a feature for this: per-message effort, which changes the effort level partway through a conversation. Effort is the setting in `output_config.effort`. It has five levels and defaults to `medium`. With per-message effort, the chat can stay at a lower level for quick questions and go higher for the rotation plan.

Per-message effort is in beta on supported platforms, so confirm that yours is one of them. Pick the levels by comparing quality and cost on real chats, and try `max` last, because it can use many more tokens without a better result.